# FAQ: the last stage of an MCP tunnel rollout in Claude Enterprise

These answers cover an MCP tunnel whose stack runs under Docker Compose on Linux and whose MCP servers have been added as custom connectors in claude.ai. `mcp-proxy` is the stack's proxy.

**What generates the test traffic?**
A member of the organization does, from claude.ai. The member finds the tunnel's connector in their connector settings, clicks **Connect** to sign in, and asks Claude to use one of the connector's tools.

**How does the engineer see the outcome?**
By running this in bash or zsh:

```bash
docker compose logs --since 2m mcp-proxy | grep "request completed"
```

**How soon must that command run?**
Within 2 minutes of the tool call. The `--since 2m` flag restricts the output to the most recent two minutes of the log, so it helps to have the terminal open before the member sends the prompt.

**The tunnel runs on three hosts. Is one log enough?**
No. With several hosts or clusters, read the `mcp-proxy` log on every one, and have the member call the tool again until all three have shown a new `request completed` line.

**Is there an exception to checking all of them?**
Yes. If the procedure you are following names the install to test, that named install is the one to check.

**The test passed. Should the tunnel now be removed as cleanup?**
No. Removal belongs to one situation only, which is that the organization doesn't need the tunnel anymore. A tunnel that has just been verified and is about to serve members stays in place.